**Q: In what order does the AcmeBot example for Claude arrange its user message? I'd have guessed rules first, question last.**

The question comes first. AcmeBot is a role prompting example for an enterprise chatbot on Claude, and its user turn has three parts in this order: the query, the rules, then the scenario guidelines. With the bullet contents abbreviated, the skeleton looks like this:

```text
Here is the user query for you to respond to:
<user_query>
{{USER_QUERY}}
</user_query>

Your rules for interaction are:
    - ...

As AcmeBot, you should handle situations along these guidelines:
    - ...
```

The `<user_query>` tags hold the query. The list headed "Your rules for interaction are:" has three standing rules, and the final list pairs three situations with sample replies.